A sailing-club app plans passages around tides, and its developer finds that two different reasoning configurations both succeed on Claude Sonnet 4.6: one with a fixed token allowance, one that leaves the amount to Claude. Only one should ship.

When a Claude model accepts both `"adaptive"` and `"enabled"` as the `thinking` type in the Messages API, `"adaptive"` is the one to use:

```json
{
  "thinking": {"type": "adaptive"}
}
```

Three models accept both. On Claude Sonnet 4.6 and Claude Opus 4.6, thinking is off when the field is absent, `"disabled"` is accepted, and `"enabled"` (extended thinking against `budget_tokens`) is deprecated. The app therefore has to send the field to get any thinking. Claude Mythos Preview differs: it thinks adaptively by default, still accepts `"enabled"`, and returns a 400 error for `"disabled"`.